A dairy cooperative's analytics bot has Claude write a script that pulls milk yields farm by farm through the co-op's function. After the first batch, no final output appears, so the developer adds "Please finish now" beneath the data and gets a 400 `invalid_request_error` that includes `only tool_result blocks are allowed`.

Both symptoms come from programmatic tool calling on the Claude API, in which code running in the `code_execution` tool calls the application's tools. The result block for the `code_execution` call arrives only when the code completes, and that can take more than one round of tool results. Text or other content after the `tool_result` blocks is rejected. Remove the nudge, answer each round with a user message of `tool_result` blocks alone, pass back the `id` from the response's `container` field, and repeat.